**I'm new here. Our admin turned on something that manages Claude's connectors centrally through Okta. I assume I still have to request connector access after I sign in?**

That assumption is mistaken. What you describe is enterprise-managed authorization, and with it people get access to MCP connectors automatically on their first login, according to Anthropic's Claude changelog. MCP connectors link Claude to services such as Asana or Slack. Your admin provisions them through the organization's identity provider, which in your case is Okta, the first provider that the feature supports. IT keeps control of that access in Okta, and it reaches you when you first log in.